On a slide for a restaurant-review summarizer built on the Claude API, someone has added up the seconds saved by four separate changes and labeled the sum "new response time". Nobody has run the four together.

A measured latency search, the staged weighing of many speed changes on an eval, doesn't accept that figure. A stack of changes counts only once that exact configuration has been measured. Changes interact, and a change measured on one Claude model is only an estimate on another, so a sum of separate gains is a projection. To put a real number on the slide, the team switches on all four changes with the intended model, effort and thinking settings and runs them over the eval tasks, interleaved with the baseline (the current setup). A stack with three of the four, or on a different model, needs its own measurement.